**How to add a read-only switch to an infrastructure assistant**

The goal is a toggle that stops an assistant from changing servers partway through a chat. The assistant runs on the Claude API with Sonnet 5.5, which has preserved thinking: the API checks each replayed `thinking` block against the `system` prompt, the set of `tools` and the messages that came before it. The switch therefore has to work by appending, never by rewriting.

1. **Leave the `tools` list as it was sent.** Replacing it with a shorter list when the mode begins is an edit. Withdraw the write tools with `tool_removal`, and offer them again with `tool_addition` when the user leaves read-only mode. A plan mode works the same way.

2. **Leave `system` alone.** Swapping in a read-only version of the prompt is also an edit. Send the mode's instructions as an appended message.

3. **Handle a dispatcher design separately.** If the callable tools are named in the system prompt and reached through one generic dispatcher tool, changing that list would change the prompt. Keep the prompt fixed and announce each change in an appended message, in the style of "You can now call X".

4. **Avoid the temporary reminder.** It is tempting to attach "read-only is on" to each user turn and remove it before the next request. That is injection: text such as a reminder, status line or token count that exists for one request and is then stripped or rebuilt. `prefix_diff.py --scan`, a regex scan of source code, looks for the variant in which reminder tags are removed with a regex.

5. **Verify.** Capture the requests on both sides of the toggle and compare them with the `prefix_diff.py` pair diff. A pair that replays zero thinking blocks proves nothing about preserved thinking.